The lbo-model skill, from the model-builder plugin in Anthropic's financial-services GitHub repository, keeps a table of common errors in LBO (Leveraged Buyout) models. It lists hardcoding calculated values as an error because the model then doesn't update when inputs change, and the fix is to always use formulas that reference source cells. It also lists wrong cell references after copying, where formulas point to the wrong cells; the remedy is to verify all links and use appropriate $ anchoring.